**Q: We switched on group mappings for SCIM in Claude Enterprise, and now people I'd set to "Custom" have flipped to other roles. What happened?**

That is the expected behavior. When a Claude Enterprise organization has SCIM directory sync and group mappings enabled, each member's role is owned by the sync. A member who was set to "Custom" before you enabled group mappings reverts to their mapped role on the next full sync.

The exception is a member who belongs to an identity provider (IdP) group that is mapped to "Custom." To keep people on "Custom," put them in such an IdP group. This matters because custom roles, the permission sets that control feature access, only apply to members whose role is "Custom."